Stage 1 of the canva-creator skill in Anthropic's small-business plugin is the posting calendar. The skill has Claude pull content themes, channels, cadence and hard dates (launches, sales, holidays) from the approved brief and build a table with a `Path` column. That column routes every row to either Canva or text-only drafting, and each email row is tagged `Text-only` before the calendar is presented. The calendar is capped at 30 days unless the brief specifies otherwise. Scheduling conflicts, such as two posts on the same day for the same product, are flagged up front.